**Automating tasks on your own Zoom account**

When the goal is to automate Zoom tasks on an account the developer owns, the token involved expires after 1 hour and comes with no refresh step. For production use, the recommended pattern keeps that token cached in Redis. This guidance comes from the `zoom-oauth` skill in the partner-built Zoom plugin of Anthropic's knowledge-work-plugins repository, which points such developers to `concepts/oauth-flows.md`, `examples/s2s-oauth-redis.md` and `concepts/token-lifecycle.md`. The flow it names for this job is Server-to-Server (S2S) OAuth.